**Q: If I tell the Invoices & Payments for GoHighLevel plugin to bill a customer, the invoice goes out immediately, doesn't it? That makes me nervous.**

It doesn't go out immediately, because approval comes first. The `send-invoice` skill in this MakeBox plugin for Claude prepares one invoice from a plain request and gives you the customer, the lines, the total and the due date to check. After you approve, it sends the invoice from GoHighLevel by email or SMS. The skill's description says to use it when someone says invoice, bill or charge, so an ordinary request to bill a customer leads to an invoice that you review before sending.